Under the task-management skill in Anthropic's productivity plugin, the phrases "add a task" and "remind me to" are requests for a new entry in `TASKS.md`. The skill tells Claude to place the entry in the Active section, written in this format:

```markdown
- [ ] **Task**
```

If the user provides context, such as who the task is for or when it is due, Claude is to include that as well.